The `/analyze-swap-curve` command of the LSEG Financial Analytics Plugin, kept in Anthropic's anthropics/financial-services repository, runs as a workflow of six steps in this order:

1. Gather input.
2. Discover swap templates.
3. Build the swap curve.
4. Overlay the government curve.
5. Decompose real rates.
6. Synthesize curve strategy views.

Steps 2 through 5 each call an LSEG tool, while the first step questions the user and the last one turns the results into trade ideas.